**`PROXY_IMAGE` serves two Compose services in an MCP tunnel**

`PROXY_IMAGE` appears twice in the reference `docker-compose.yaml` for a Claude Enterprise MCP tunnel, once for `mcp-proxy` and once for `setup`. What sets `setup` apart is an overridden entrypoint and a Compose profile:

```yaml
  setup:
    image: ${PROXY_IMAGE:?}
    entrypoint: ["/setup"]
    profiles: ["setup"]
```

The third service, `tunnel-client`, has an image of its own, taken from `TUNNEL_CLIENT_IMAGE`. Both variables are defined in the deployment's `.env` file.